A translation-workflow company pays for all the Claude usage in its product, then rebuilds each agency's share in a spreadsheet every month to send invoices. The founders would prefer that each agency pay for its usage through its own Claude organization.

Linked billing, a feature of Claude Platform OAuth (in beta), does this, and it has prerequisites on both sides. The company needs two things: an OAuth app, which is the product's registration with Anthropic, and an identity provider that issues tokens to the product's back end. Each agency needs a Claude organization that pays Anthropic directly. Before planning the integration, the founders should confirm that they have an identity provider for their back end and ask their agencies how their Claude organizations pay, since direct payment to Anthropic is required.